The identity server at Lucía's travel company is moving to a new hostname, so the tokens it signs will carry a different `iss` claim. She needs Anthropic to recognize the new value.

The `issuer_url` body parameter (minimum length 1) of the Claude API's beta Update Federation Issuer endpoint replaces the `iss` value to match against on a federation issuer, a trusted external OIDC provider:

```bash
curl https://api.anthropic.com/v1/organizations/federation_issuers/$FEDERATION_ISSUER_ID \
    -H 'Content-Type: application/json' \
    -H 'anthropic-version: 2026-10-21' \
    -H "Authorization: Bearer $ACCESS_TOKEN" \
    -d '{"issuer_url": "https://login.example.com"}'
```

`$ACCESS_TOKEN` is an `org:admin` OAuth access token, not an Admin API key. Lucía's issuer uses discovery mode with no `discovery_base`. In that case the same URL is where Anthropic fetches the OIDC discovery document and signing keys, so her change also repoints the JWKS source. A change to a well-known shared platform is rejected while any live rule under the issuer would not constrain tenant identity.